**Do I need a cloud account to try the Kubernetes tier of "Hosting your agent"?**

I'd like to test the multi-tenant Claude Agent SDK setup from the Claude Cookbook before asking anyone for a real cluster.

**Answer:** No cloud account is required. The tier runs end-to-end on a local kind cluster:

```bash
cd hosting/kubernetes
ANTHROPIC_API_KEY=sk-ant-... ./kind-quickstart.sh
```

The quickstart script prints bearer tokens for two demo tenants, alice and bob. To talk to the agent, use the same `curl -N POST /sessions/{id}/messages` request as in the Docker and Modal tiers. The differences are that you aim it at the gateway on port 8080 and include a header such as `Authorization: Bearer <alice-token>`. Sessions are scoped to the tenant that created them, so bob's token gets a 403 on alice's session.